**Combining interviews and numbers in the synthesize-research skill**

The product-management plugin in Anthropic's knowledge-work-plugins GitHub repository includes a skill named synthesize-research, which turns interview notes, survey responses and feedback into structured insights. It separates qualitative methods, such as interviews and observation, from quantitative methods, such as surveys and analytics, and arranges them in a three-step sequence called the qual-quant feedback loop.

Qualitative work opens the loop. Interviews and observation reveal what is happening and why, and they generate hypotheses. Quantitative validation comes second: surveys and analytics reveal how much and how many, testing those hypotheses at scale. The third step is a qualitative deep-dive, a return to qualitative methods to understand quantitative findings that were unexpected.

Each kind of evidence also serves the other. Quantitative data helps prioritize qualitative findings, because a theme from interviews is more important if usage data shows that it affects many users. Qualitative data, in turn, explains quantitative anomalies. The skill illustrates this with a drop in retention, which is only a number until interviews reveal that a confusing onboarding change caused it.

For reporting, the skill recommends combined evidence, in which a figure sits beside its explanation. Its model sentence reads: "47% of surveyed users report difficulty with X (survey), and interviews reveal this is because Y (qualitative finding)."

The two kinds of source may tell different stories, which the skill calls "signal, not error." It tells Claude to check whether different populations were measured, whether stated preferences from a survey differ from actual behavior in analytics, and whether the quantitative question captured what it was meant to capture. Claude is then to report the disagreement honestly and investigate further rather than choose one source.